Documents stored off the local machine are reachable in Claude Cowork through a cloud storage connector, such as Box, Google Drive, or SharePoint or OneDrive via Microsoft 365. Data that a team keeps in a CRM or project tool is reachable through connectors for Salesforce, HubSpot, Notion, Asana, Linear and others. Anyone deciding which app to link first should start where most of their work context lives, and many users get the most value from email and cloud storage.